`status` is the field of a `tool_result` block that controls whether a tool call remains open when you use async tools on the Claude Messages API (stable, on select models such as Claude Sonnet 5.5). One value keeps the call alive:

```
status: "running"
```

A block carrying that value is named a running result. Every other `tool_result` block is named a final result, and sending one ends the call.